**Reference: the ten tools of the Meltwater MCP server**

The Meltwater MCP server, listed on the Claude marketplace, links AI tools and workflows with Meltwater's media and social intelligence. Using it depends on having an active Meltwater subscription. The server offers ten tools, and their names fall into three groups by prefix: one tool stands alone, six begin with `listening_`, and three begin with `unified_retrieval_`.

The tool that stands alone is `explore_plus_list_searches`. No other tool in the set starts with `explore_plus_`.

The six listening tools form the largest group:

```
listening_create_search
listening_delete_search
listening_get_search
listening_list_filter_sets
listening_list_searches
listening_update_search
```

Five of these six names end in `search` or `searches`, with the verbs create, delete, get, list and update. The remaining one, `listening_list_filter_sets`, refers to filter sets instead of searches.

The three unified retrieval tools complete the set:

```
unified_retrieval_document_retrieval_tool
unified_retrieval_query_gen_tool
unified_retrieval_statistics_retrieval_tool
```

Each of these three ends in the suffix `_tool`, which the other seven names lack. Two of them contain the word `retrieval` twice, once in the prefix and once after `document` or `statistics`, while the third has `query_gen` in the middle.

Counting across all groups, three tool names contain the verb `list`: `explore_plus_list_searches`, `listening_list_filter_sets` and `listening_list_searches`.